**Briefing: the QuanterLab plugin**

QuanterLab is a plugin listed in the Claude marketplace on claude.com, at https://claude.com/marketplace/plugins/quanterlab. Its subject is trading rules and strategies, and everything it offers works through the user's QuanterLab account.

The marketplace listing describes the plugin in one sentence: "Test trading rules in words, check them on years they never saw, scan an index for candidates, run your saved strategies and follow one as a simulated paper trade, through your QuanterLab account."

That sentence names five capabilities. The first two concern trading rules. A user can test rules that are written in words, and can check those rules on years they never saw. In that phrase, "they" refers to the rules, so the check uses years of data that are new to the rules being examined.

The third capability is a search: the plugin scans an index, meaning a defined group of securities, for candidates.

The last two concern strategies. QuanterLab can run the strategies that the user has saved, and it can follow one strategy as a paper trade. A paper trade is a practice trade tracked without real money, and the listing calls this one simulated.